If an advisor directs that a position be proxied or left out of a client review's calculations, the prep document discloses it by name and value next to the dollar total that was used. Accounts falling outside the confirmed set are treated differently: they aren't exclusions, so they must never be named there. With no exclusions at all, the disclosure is dropped. The line that carries it is "Figures computed on", in the Data Note of the template for `/pre-meeting`, a skill in Anthropic's Claude for Financial Advisors plugin.